**Auditing where a workspace's retained prompts and completions go**

The prompts and completions that Anthropic retains from a Claude workspace are sent to a storage bucket after External Storage has been attached and the attach has taken effect. The compliance activity feed at `GET /v1/compliance/activities` logs that attachment as `platform_workspace_external_storage_attached`. Clearing the workspace's storage in an update, changing it in an update, or archiving the workspace detaches the storage, and each such detach is logged as `platform_workspace_external_storage_detached`.